**Packaging an answer and its criteria for a Claude grader**

To judge an eval output, Claude needs two things: the response under review and the rubric that defines correctness. A Python template can announce both, wrap them as `<answer>{answer}</answer>` and `<rubric>{rubric}</rubric>`, and produce `[{"role": "user", "content": user_content}]` as the messages for the request. In "Building evals", a Claude Cookbook recipe dated March 3, 2024, the function doing this work is `build_grader_prompt(answer, rubric)`.

```python
def build_grader_prompt(answer, rubric):
    user_content = f"""You will be provided an answer that an assistant gave to a question, and a rubric that instructs you on what makes the answer correct or incorrect.
Here is the answer that the assistant gave to the question.
<answer>{answer}</answer>
Here is the rubric on what makes the answer correct or incorrect.
<rubric>{rubric}</rubric>
An answer is correct if it entirely meets the rubric criteria, and is otherwise incorrect.
First, think through whether the answer is correct or incorrect based on the rubric inside <thinking></thinking> tags. Then, output either 'correct' if the answer is correct or 'incorrect' if the answer is incorrect inside <correctness></correctness> tags."""
    return [{"role": "user", "content": user_content}]
```